**I want to see what's inside the token Idira SWA gives my app for the Claude API. Can I just drop it into one of those online JWT decoder sites?**

No. A JWT-SVID, the short-lived token that Idira Secure Workload Access (SWA) issues and Workload Identity Federation exchanges for an Anthropic access token, is a live credential. Keep it out of web-based decoders.

Decode it in the place where the workload runs, which shows what SWA issues to that workload. On Kubernetes, get into the application container with `kubectl exec`. On a virtual machine or bare-metal host, run the decoding command as the workload's user.